Being told when a session changes state is an alternative to asking repeatedly in the Claude Managed Agents beta. The notification is thin, so your server follows it up by fetching the details, and it checks the delivery through HMAC verification. This push mechanism is Managed Agents webhooks, and the receiving endpoint is registered in the Console.